**Q: Shapes plugin for Claude: which tools cover employees and org structure?**

Shapes MCP, which connects Claude to live HR data and is listed in the Claude Marketplace, has ten tools in this area. Eight of them concern employees and the organization:

- `get_employees`
- `get_employee`
- `get_current_user`
- `get_employee_field_types`
- `get_employee_field_values`
- `get_entities`
- `get_profile_picture`
- `employee_insights`

The other two concern the hierarchy: `get_reporting_chain` and `search_in_hierarchy`. Note that `get_employees` and `get_employee` are separate tools, one plural and one singular. These ten sit alongside the Shapes MCP tools for performance reviews, time away and attendance.